**Q: Just checking before I start: the Fusion connector used by Claude for Manufacturing can't work from a file on disk, and I need the design open in Fusion. Correct?**

Correct. The plugin's CAD adapter reference says Fusion must be open with the document active, and that there is no file-only path. That requirement is one item in the reference's list of behaviors observed on the live Fusion connector, meaning the tools `fusion_mcp_read` and `fusion_mcp_execute` with the script feature type. According to the reference, each behavior on that list has produced a wrong answer or a lost call, and its instruction is to read them all before the first call to the connector.